**Sharing a traffic log without scrubbing it by hand**

Kwame wants to attach HTTP traffic from a failing login to a bug ticket. Until now he has deleted tokens from copied logs line by line.

The Network tab of the MCP Inspector web client handles much of this. Credential values in headers and bodies appear as `••••••••` behind a **Reveal** toggle, which works per body and per headers table. The log itself keeps those values as sent, so Kwame can still check them. **Export** writes redacted copies, which is what he attaches.

Three things are removed when an entry is captured and cannot be revealed: a URL's credential query parameters, webhook signing secrets, and truncated JSON bodies.

The Protocol and Console tabs otherwise show traffic as sent, so Kwame reviews anything taken from them before sharing it.